At a veterinary clinic chain, the booking assistant passes every tool reply through one shared helper, which attaches a line such as "Remember the clinic closes at six." That worked until the developer let Claude check appointment slots from a script.

The script uses programmatic tool calling on the Claude API, where Claude's code calls tools inside a code execution container (`code_execution_20260120` or later). While such calls are pending, the `user` message that answers them may hold `tool_result` blocks and nothing else. A text block is invalid wherever it sits, including after the results.

Regular client-side tool calls are exempt and still allow text after the results. The helper can branch on the `caller` field of the `tool_use` block and drop the reminder when the call came from code:

```json
"caller": {
  "type": "code_execution_20260120",
  "tool_id": "srvtoolu_xyz789"
}
```